**I'm new to this. If I want Claude to find a particular prospect or account in Outreach, do I need the record's Outreach ID, or are there other ways to look it up?**

An ID is only one of three routes. The Outreach plugin for Claude offers three lookup tools each for prospects, accounts, opportunities and users: get by ID, search by name, and search by external ID, which appears as `ext_id` in the tool names. For prospects, the set is:

```
prospect_get_by_id
prospect_search_by_name
prospect_search_by_ext_id
```

The other record types follow the same three-way pattern. Examples from the Claude marketplace listing include `account_get_by_id`, `opportunity_search_by_name` and `user_search_by_ext_id`.